**I used to send tasks from my phone to Claude Desktop with Dispatch. How do I set that up again?**

You can't, because Dispatch is retired. To send work from your phone now, use Claude Code on mobile. If you have Dispatch memory and chats that you want to keep, the Dispatch help article at https://support.claude.com/en/articles/13947068 covers saving them. For sessions that run in the Claude Desktop Code tab, Remote Control makes a local or SSH session appear in the Claude apps on devices signed in to your claude.ai account. Its options are in **Settings > Code** or **Settings > Claude Code**.